**tres-wallets-upload: reporting exchange account results**

The tres-wallets-upload skill, part of the TRES Finance plugin for Claude Code, creates exchange accounts by calling the `updateBatchInternalAccounts` mutation through the TRES MCP. Once the call returns, the skill tells Claude to show success or failure for each account, to surface the `issueType` and `errorMessage` of every failure, and to offer to retry the accounts that failed. Both fields come from this part of the mutation's response:

```graphql
validationResults {
  iaIdentifier
  validationResult {
    issueType
    errorMessage
  }
}
```